**Q: So my `TaskCreated` script spots a bad task. How do I reject it, and does Claude find out why?**

A Claude Code `TaskCreated` hook, which runs while a task is being created with the `TaskCreate` tool, has two ways to block. The first is to exit with code 2, in which case the text you wrote to stderr becomes the message. The second is to return a JSON decision, in which case `reason` becomes the message:

```json
{"decision": "block", "reason": "Task needs a description"}
```

Both routes end the same way. Claude Code deletes the task and hands your message back to Claude as the tool's error, so Claude does see the explanation you wrote.